One Claude model appears to lose badly to another on a calendar-booking agent for a dance studio, and the developer is ready to report a wide gap. Skimming the losing model's transcripts, though, she finds many attempts that died at the same spot: her test harness rejected the way that model formatted its tool calls.

When a `/claude-api hillclimb` loop compares models on an eval, failures are classified per model before any gap is quoted. A failure mode that only one model triggers, such as a tool-calling convention the harness rejects from that model, is a harness bug confounding the comparison. It is not a capability difference. The report therefore gives the gap twice, once with those attempts included and once with them excluded, so the studio's model choice does not rest on a flaw in the test setup.